A draft runbook at an esports league starts with "edit the config to point at the new version, then check it." It covers the software that lets Claude reach the match scheduling tools, which the league has installed in more than one place.

The order is backward for an MCP tunnel in Claude Enterprise: no file should change until the release passes verification. The upgrade to a new release has five steps, done for each install of the tunnel stack:

1. Verify the release.
2. Rebuild any images that you built.
3. Prepare the new release.
4. Apply the change.
5. Test the tunnel with a tool call.

The league repeats the list for every install. If the tunnel's page shows a **Beta** badge or **Beta token**, or lacks a **Connect tokens** section, the research preview upgrade checks come before these steps.